Hannah administers developer tools at a publishing firm. She wants staff to reach Claude Code with their normal work login, wants contractors limited to different models than employees, and wants usage figures on the dashboards her team already watches.

Claude apps gateway, Anthropic's self-hosted proxy included in the `claude` binary, covers all three. Developers run `/login` in Claude Code and sign in with the corporate identity provider (IdP). The gateway then enforces model access and managed settings by IdP group, so Hannah's contractor group and employee group can receive different rules. For reporting, it emits usage metrics in OpenTelemetry Protocol (OTLP) to the organization's own observability stack, which is where her dashboards live. The sign-in is a browser SSO step that each developer approves.